**`evaluated_permission: "deny"` on `agent.custom_tool_use`**

`deny` is one of three values of `evaluated_permission`, the server's permission decision on an `agent.custom_tool_use` event in Claude Managed Agents (beta). That event is emitted when the agent calls a custom tool. With `deny`, the call is not for the client to run. The server closes the call itself with an error result, and any result that the client sends for the event's id has no effect.